**Telling an MCP client at what dimensions an icon works**

A Model Context Protocol (MCP) client that gets an icon with no size information should treat it as usable at any size. To be more specific, the icon can carry a single string listing its usable sizes, such as "48x48" or "48x48 96x96", with "any" suiting a scalable format like SVG. That string is the optional `sizes` property of `Icon`, as accepted in SEP-973 (created 2025-07-15) and shown here in TypeScript:

```typescript
const icon: Icon = {
  src: "https://example.com/icon.svg",
  sizes: "any",
};
```